When a sprint ends, an engineering team usually needs a look back at shipped and slipped work for its retrospective meeting, and the incoming on-call engineer needs a briefing. Both can be drafted from material that already exists: the closed cycle in the issue tracker and the conversation in team channels. The product that handles this is Claude Cowork, which writes the retro and the on-call handoff as two distinct documents. On Claude Academy the use case is filed under Engineering and rated at 10 minutes.